One question in, one final answer out is the simplest shape of a tool conversation, and the Go SDK's beta tool runner for the Claude API serves it with `RunToCompletion()`. A program that wants to process every message along the way uses an iterator, which is `All()`. When the code should decide for itself when the next step happens, the method to call is `NextMessage()`. The tool runner is the helper that automates the loop of tool calls and results.